**One of the files our self-hosted Agent Proxy pod mounts from a Kubernetes Secret has to be swapped out. I assumed I'd just edit the existing Secret. Is that right?**

No, build a replacement Secret. The sequence for the self-hosted Agent Proxy is:

1. Create a new Secret with the new file, and include every other file that the pod reads from the old Secret.
2. Point the pod at the new Secret.
3. Wait until the rollout finishes.
4. Confirm that the `API:` line of `doctor` passes and that a session works through the proxy.
5. Delete the old Secret.

Both checks in step 4 need to succeed before the old Secret goes away. If the file is a private key, don't write it with `kubectl apply` or `--from-literal`.